# Design Note: Bringing a Git Marketplace into Claude Enterprise

**Goal.** Our Claude Enterprise organization wants to add a plugin marketplace kept in a Git repository, check it first, and decide who can use its plugins. The work divides between the Plugins API and claude.ai.

**Stage 1: validate through the API.** Two endpoints check marketplace content before it is connected: `POST /v1/organizations/plugin_marketplaces/validate_repository` and `POST /v1/organizations/plugin_marketplaces/validate_archive`. Our pipeline runs validation before anyone connects the repository.

**Stage 2: connect in claude.ai.** The Plugins API has no endpoint for creating a marketplace, connecting it to a repository or deleting it. Those actions take place in claude.ai, so the plan includes a handoff from the pipeline to a person at this point.

**Stage 3: find the marketplace.** After the connection, the pipeline calls `GET /v1/organizations/plugin_marketplaces` to find the marketplace's ID. `GET /v1/organizations/plugin_marketplaces/{marketplace_id}` then looks up that one marketplace.

**Stage 4: set a default.** An installation setting says who can use an organization-owned plugin. `POST /v1/organizations/plugin_marketplaces/{marketplace_id}` sets the default installation setting for the plugins in the marketplace.

**Stage 5: configure individual plugins.** Where one organization-owned plugin needs its own setting, we use the installation settings resource:

```http
GET    /v1/organizations/plugins/{plugin_id}/installation_settings
POST   /v1/organizations/plugins/{plugin_id}/installation_settings/{target}
DELETE /v1/organizations/plugins/{plugin_id}/installation_settings/{target}
```

The `GET` call reads who can use the plugin. The `POST` call sets access for the whole organization or for a single group, and the `DELETE` call removes either setting.

**Decommissioning.** If we stop using the marketplace, we delete it in claude.ai, the same place where it was created.